When an example is run several times for one variant in a hillclimb eval (claude-api skill, state schema v2), each run gets its own array entry with a numeric score per metric id:

```json
[ { "scores": { "accuracy": 1 } }, { "scores": { "accuracy": 0 } } ]
```

Neither entry gives a repetition number, so they default to their array indexes, 0 and 1. The 0-based number can be set in `rep`. Other optional fields are `status`, `explanation`, `model`, `perf`, `attachment` and `transcript` (a `Turn[]`). Each entry is a `RepResult`.